`analysis_model` is a field of `MerchantAgentConfig`, defined in `merchant_agent/config.py` in Anthropic's anthropics/commerce-agents repository. It selects the model that runs the delegate, the second model call whose built-in instance on `MerchantAgent` is `run_analysis`. A value of `None` means that the delegate uses `model`, the field that also runs the turn loop.